Aisha wants hands-on practice keeping long-running agents within their context, but the notebook she cloned stops at its first checks. It is the Claude Cookbook "Context engineering: memory, compaction, and tool clearing," published March 20, 2026 and run with `claude-sonnet-4-6` and the anthropic Python SDK 0.84.0.

It needs Python 3.11+ and three packages:

```
%pip install anthropic python-dotenv matplotlib
```

Her API key must be set as `ANTHROPIC_API_KEY`, either in the environment or in a `.env` file:

```
ANTHROPIC_API_KEY=your-key-here
```

The notebook raises a `ValueError` if the key is missing. It also asserts that `research_corpus.py` is present, so that file must sit alongside the notebook. It is included in the repository and defines `CORPUS`, eight synthetic review documents totaling about 320K tokens. When running from the cookbooks repo, her working directory must be `tool_use/context_engineering`.